Membership in `model_fields_set` tells whether a field was present in a response parsed by the Anthropic Python SDK. The check matters because a documented field reads as `None` both when the Claude API sent `null` and when it left the field out. A name absent from `model_fields_set` was missing. A name that is present with a `None` value was null.

```python
from anthropic import Anthropic

client = Anthropic()

response = client.messages.create(
    model="claude-opus-5-6",
    max_tokens=1024,
    messages=[{"role": "user", "content": "Hello"}],
)
if response.stop_sequence is None:
    if "stop_sequence" not in response.model_fields_set:
        print("field was not in the response")
    else:
        print("field was null")
```